Keeping a conversation's prompt cache alive while telling the model something new depends on where the new text lands. Prompt caching in the Claude API matches on the prefix, and text placed behind the existing history leaves that prefix alone. A travel-planning app that learns of an itinerary change on turn twelve can therefore pass the update as one more entry in `messages[]` with `role: "system"`. That entry is a mid-conversation system message. It is available where both the model and the platform support it, such as Claude Fable 5.1 on a supporting platform. Claude Sonnet 5 lacks it.